A fleet-maintenance platform logs the final cost of each agent job that stops for lack of funds, and its developer needs to know which stream event carries the number and when it arrives.

When a session in Claude Managed Agents (beta) reaches its budget, the hard ceiling on spend at public list rates, the event stream shows this sequence:

1. `session.thread_status_idle` with a `stop_reason` of `budget_reached`, as each thread pauses.
2. `session.usage`, with the session's cumulative usage and list cost.
3. `session.status_idle` with a `stop_reason` of `budget_reached`.

The usage event always immediately precedes this idle event. The logger can therefore hold on to the latest `session.usage` event and record it when `session.status_idle` arrives with `budget_reached`. If the session has workflow runs open, each one that isn't already idle also gets a `workflow_run.status_idle` event, which the handler should expect.